**Q: Each work item my Managed Agents poller returns has a `secret` field. What is it for, and can I print it while debugging?**

Don't print it; it must never be logged. In a Claude Managed Agents self-hosted environment, `work.secret` is a credential scoped to one session. Your orchestrator passes it into that session's container as `ANTHROPIC_WORK_SECRET`, and the worker inside authenticates with it. The same credential covers memory stores: the SDK worker uses it when downloading the stores attached to the session.

Limit where it travels as well. The secret belongs only in the sandbox that serves its session, so keep it out of containers serving other sessions.